**Q: Planning our cutover to RS256 for Claude sign-in. Can I deploy an RS256-only verifier at the exact moment I hit save in the Console?**

Don't count on an instant change. When you switch a Sign in with Claude app (in beta) to RS256 in the Claude Console, the switch takes effect within 2 minutes. Until it does, any given ID token might be signed with ES256 or with RS256. If your verifier can accept both algorithms, have it do so for that period. A library that accepts just one of them might reject a sign-in during that window, so an RS256-only verifier deployed at save time could turn away a user whose token was still signed with ES256.